A marketing director has answered a few questions about a one-directional NDA with a design agency: her company is the only one disclosing, the disclosure is narrow, and no deal, hire or investment is involved. Her legal team never recorded a view on this kind of arrangement, so she asks what happens next.

In Anthropic's commercial-legal plugin (anthropics/claude-for-legal), the nda-review skill has Claude combine the one-way questionnaire answers with the team's playbook position in `~/.claude/plugins/config/claude-for-legal/commercial-legal/CLAUDE.md` to decide GREEN, YELLOW or RED.

When the playbook takes no position on the fact pattern, the instruction is specific: flag YELLOW and surface the questionnaire answers for the approver. YELLOW is the bucket for NDAs that need a lawyer's eyes on specific items. Her agency NDA therefore goes to the approver with her answers attached, even though the answers look benign.